**Organization instructions** is the Claude for Government setting, under Claude behavior on the **Config** page, that holds instructions Claude follows for everyone in your organization, in every product. Its default is None. The instructions guide how Claude responds, and they are not an enforced restriction. Members do not see the instructions in their applications.